# Release status and data handling of the session viewer

The session viewer is the part of the Claude Console that shows what an agent did during a Claude Managed Agents session. Developers and Admins, the only roles with access, reach it from the Sessions page at `platform.claude.com/sessions`. That page lists the workspace's sessions, and its **Created by** column identifies who started each one.

## Availability

For Managed Agents the viewer is always on. Its status is beta, and that status holds for every model on both supported platforms, the Claude API and Claude Platform on AWS. Beta headers give access to experimental features before they join the standard API, and the header that Managed Agents requires is:

```
managed-agents-2026-04-01
```

## Retention

A session is a stateful resource. Its transcript doesn't disappear when the agent finishes; it remains stored until you delete it. Managed Agents is not eligible for zero data retention (ZDR). One exception exists: self-hosted Managed Agents under Legacy ZDR.

## HIPAA

Managed Agents is not eligible for HIPAA. The ineligibility extends to all Managed Agents sub-features, so the session viewer shares it.

## Endpoints covered

The data handling terms above apply to three endpoints:

* `/v1/agents`
* `/v1/sessions`
* `/v1/environments`

| Question | Answer |
| --- | --- |
| Is the viewer on? | Always, for Managed Agents |
| Status | Beta on all models |
| ZDR | Not eligible, except self-hosted under Legacy ZDR |
| HIPAA | Not eligible, sub-features included |